**`externalStorage.activate` and `externalStorage.delete` (Anthropic TypeScript SDK, beta)**

`client.beta.organization.externalStorage.activate` sends POST /v1/organizations/external_storage/{external_storage_id}/activate and returns a `BetaExternalStorage`. `client.beta.organization.externalStorage.delete` sends DELETE /v1/organizations/external_storage/{external_storage_id} and returns a different type, `BetaDeletedExternalStorage`. Both beta methods act on one external storage entry of an organization, so each takes `externalStorageID` first and an object of request parameters second.

```ts
client.beta.organization.externalStorage.activate(externalStorageID, { ...params }); // -> BetaExternalStorage
client.beta.organization.externalStorage.delete(externalStorageID, { ...params });   // -> BetaDeletedExternalStorage
```